Editors at a board-game publisher wanted a plain account of every correction Claude made to their rulebook files. The developer's prototype applied the change and stopped, so editors saw altered text with no explanation.

The text editor tool's workflow in the Messages API has a further step. On a `str_replace` request, the application pulls out the file path, the old text and the new text, and makes the swap. In Python:

```python
def run_str_replace(tool_input):
    path = tool_input["path"]
    with open(path) as f:
        text = f.read()
    with open(path, "w") as f:
        f.write(text.replace(tool_input["old_str"], tool_input["new_str"]))
```

`old_str` has to match the file exactly, including whitespace and indentation. The application then returns the result to Claude. A supported model such as `claude-opus-5-6` closes with a complete explanation of what it found and what it changed, which the app shows to the editors.